**Code review: a Claude Code project settings change**

The pull request adds this `env` block to the repository's project settings file. Claude Code reads environment variables from the `env` key of a settings file.

```json
{
  "env": {
    "CLAUDE_CODE_DISABLE_ATTACHMENTS": "1",
    "CLAUDE_CODE_DISABLE_BG_STABLE_PATH": "1",
    "CLAUDE_CODE_DISABLE_BUNDLED_SKILLS": "1"
  }
}
```

**`CLAUDE_CODE_DISABLE_ATTACHMENTS`: no effect here.** Where it applies, a value of `1` disables attachment processing, so an `@` file mention goes out as plain text and is not expanded into the file's content. Claude Code ignores it in project and local settings, so this line should come out.

**`CLAUDE_CODE_DISABLE_BG_STABLE_PATH`: please move it.** It belongs in the `env` block of user settings, a managed settings file, or an MDM policy, and not in a shell. It concerns macOS with the native installer on v2.1.295 or later, where it runs each background session's host process from the installed binary instead of `~/.local/share/claude/ClaudeCode.app`. Anyone who enables it should expect that macOS may ask again for permissions such as folder access, including after every update.

**`CLAUDE_CODE_DISABLE_BUNDLED_SKILLS`: the description overstates it.** The PR text says this removes all skills and commands. It removes bundled skills and bundled workflows, the same as the `disableBundledSkills` setting. The skills in `.claude/skills/` and `.claude/commands/`, and those from installed plugins, are untouched. Built-in commands such as `/init` are hidden from the model, yet a person can still type them. `/doctor` stays typable too, and hiding it calls for `DISABLE_DOCTOR_COMMAND` instead.